# How to write a tool-use loop by hand with the Claude TypeScript SDK

A tool is a function that your code runs when Claude asks for it. This loop handles two such tools, `get_weather` and `get_forecast`. It assumes that `client` is a Claude TypeScript SDK client, `tools` holds both definitions, `messages` starts with the user's question, and `getWeather` and `getForecast` are your own lookups.

**1. Dispatch on the tool name.** A `switch` routes each request to the right function. The loop is the same whether you have one tool or several.

```typescript
function runTool(name, input) {
  switch (name) {
    case "get_weather":
      return getWeather(input.city);
    case "get_forecast":
      return getForecast(input.city);
  }
}
```

**2. Call the API and check the stop reason.** A response with `stop_reason: "tool_use"` tells your code to run a tool. It carries a `tool_use` content block with the tool's name and the input Claude chose. With any other stop reason, the loop prints the `text` blocks as the final answer and exits.

**3. Record the turn and return the results.** Push the assistant's content first. Then turn every `tool_use` block into a `tool_result` whose `tool_use_id` matches that block's `id` and whose `content` is the function's output, and send the results in a user message.

```typescript
while (true) {
  const response = await client.messages.create({
    model: "claude-sonnet-5",
    max_tokens: 1024,
    messages,
    tools,
  });

  if (response.stop_reason !== "tool_use") {
    for (const block of response.content) {
      if (block.type === "text") console.log(block.text);
    }
    break;
  }

  messages.push({ role: "assistant", content: response.content });

  const toolResults = response.content
    .filter((block) => block.type === "tool_use")
    .map((block) => ({
      type: "tool_result",
      tool_use_id: block.id,
      content: runTool(block.name, block.input),
    }));

  messages.push({ role: "user", content: toolResults });
}
```

**4. Extend it.** A third tool takes two edits: a new entry in the `tools` array and a new `case` in the switch.